`client.beta.organization.ip_allowlist.retrieve()` in the Anthropic Python SDK sends `GET /v1/organizations/ip_allowlist`, a beta Claude Admin API call.

```python
import anthropic

client = anthropic.Anthropic()
allowlist = client.beta.organization.ip_allowlist.retrieve()
print(allowlist.ip_ranges)
print(allowlist.ip_ranges_version)
```

The object it returns has `type` `ip_allowlist`. `ip_ranges` lists entries such as `"198.51.100.0/24"`, `ip_ranges_version` is a string identifying this list, and `enforcement` gives the state of the allowlist.